**devexpress-blazor-gauges: gauges only, right?**

No, the name is narrower than the coverage. The `devexpress-blazor-gauges` skill in the DevExpress Blazor Components plugin, listed in the Claude marketplace, generates and configures several DevExpress Blazor visualization components. These include `DxBarGauge`, `DxRangeSelector`, `DxSankey`, `DxSparkline` and `DxMap`. It is intended for use when building dashboards with gauges and range selection. Chart components such as `DxChart` and `DxPieChart` belong to a separate skill in the same plugin, `devexpress-blazor-charts`.